Two roles qualify a member for the title of administrator in Claude Platform OAuth (beta): Admin and Billing. The membership in question is in an organization account with Anthropic. If your company has three customers linked for billing, four such accounts are involved: yours plus one for each customer. Each of these accounts is called a Claude organization.